**Q: I've done estate work for years and I've always read the balance sheet in the estate software as the client's intended setup. Does the estate-and-tax-brief skill use it that way?**

It doesn't. The estate-and-tax-brief skill in Anthropic's Claude for Financial Advisors plugin treats the estate platform's balance sheet as the record as it stands, not as the plan's intent. The balance sheet lists each major asset or account, how it is owned and who it pays on death, as a platform such as Wealth.com has it on file. It therefore belongs on the "actual" side of the comparison and can stand in for the custodian in Step 4, which gathers what the accounts actually show. Intent comes from the plan structure: the trusts, what each is supposed to hold and who inherits what.